`read:org_audit` can't change anything, but "read-only" describes what it does, not how much it sees. If the Compliance API is enabled for a Claude Enterprise organization, an Enterprise Admin API key with this audit scope reads content belonging to members. Five kinds are included: chats, files, projects, artifacts, and session transcripts. The scope's coverage includes every read endpoint of the Compliance API.